Batch results that can no longer be downloaded may simply be too old: the Message Batches API makes them available for 29 days. A developer checking that deadline should count from the time the batch was created, not from the time processing finished. In field terms, the window runs from the batch's `created_at` value rather than its `ended_at` value.